An account executive closes deals with phrases nobody ever wrote down, and her manager would like the company's writing guidance to learn from her recorded calls. He also doesn't want one rep's habits to become company law.

The discover-brand skill in Tribe AI's Brand Voice plugin for Claude Cowork handles this through its CONVERSATIONAL category, which covers implicit brand voice found in actual communications. Signals include sales call transcripts (especially successful ones), meeting notes with customer-facing language, internal discussions about positioning, and Slack threads discussing brand decisions. Gong recordings of top performer calls and Slack #brand channel discussions about tone are examples. The trust weight is 0.6, because such material is "valuable for patterns, not prescriptive". Her calls contribute evidence, but they carry less weight than official guides (1.0) or working templates (0.8).